**Do constructor arguments override the service account on Cloud Run?**

*I assumed the attached service account always takes priority on Google Cloud. If I pass a credential in code to the SDK client for Claude Models on Google Cloud (Anthropic managed), is it ignored?*

It's the other way around. The client looks in a fixed order and stops at the first credential it finds:

1. A token provider (a function or token source that returns an access token) passed at client creation, `token_provider` in Python.
2. A Google credentials object passed at client creation, `credentials` in Python. The Go SDK lacks this option.
3. Application Default Credentials (ADC).

The service account attached to your Cloud Run workload is an ADC source, so it comes last and is used only when you pass neither of the first two.